The lock in the Claude Cookbook's Python instant compaction recipe is never held during the background summarization request to Claude. It covers two short steps only: reading the existing summary and its index beforehand, and saving `session_memory`, `last_summarized_index`, `tokens_at_last_update` and `last_update_time` afterward. If nothing has been added since the last summary, the work ends without an API call, and any exception is printed rather than raised. This thread-safe routine is `_background_memory_update` in `InstantCompactingChatSession`.

```python
# Write-back step, after the API call has returned
with self._lock:
    self.session_memory = new_memory
    self.last_summarized_index = snapshot_index
    self.tokens_at_last_update = current_tokens
    self.last_update_time = time.time()
```